For an architecture write-up, Dmitri, a new hire at an agricultural software firm, has to record where the company's agent memories on Amazon Bedrock are kept. He also wonders whether that answer could change and need rechecking.

The Anthropic Terraform provider reports this through the `anthropic_beta_bedrock_memory_store` data source, which retrieves a memory store, a named container for agent memories. Its read-only `backend` attribute says where the store's memories are kept, and it never changes.

```hcl
data "anthropic_beta_bedrock_memory_store" "fields" {
  memory_store_id = "memstore_..."
}

output "store_backend" {
  value = data.anthropic_beta_bedrock_memory_store.fields.backend
}
```

There is little to unpack inside it. The only nested attribute of `backend` is `managed`, and the schema lists no fields for `backend.managed`, so Dmitri has no further named details to copy into his write-up. The provider itself is in public beta, so breaking changes are possible.